**What happens after a developer submits a server to Claude's directory**

An automatic scan for policy compliance is what a server receives from Anthropic once its developer submits it for listing in Claude. The default outcome is approval under the Community label, and publishing the approved connector is then the developer's step. This is the listing process for the Connectors Directory, and it begins before submission, when the developer works through the connector pre-submission checklist.